**Q: Which hook fires when a tool needs approval? Python SDK.**

That's `PermissionRequest`. In the Claude Agent SDK, it fires when a tool call needs a permission decision, and it exists for custom permission handling. It's available in both Python and TypeScript, so your Python agent can use it.

A hook is a callback function registered under an event name in the `hooks` field of your agent options, which is `ClaudeAgentOptions` in Python. Two similarly named or related events have different triggers. `PreToolUse` fires on a tool call request and can block or modify it. `PermissionDenied` fires when auto mode denies a tool call, and it's TypeScript-only.